**Are my account numbers from Personal Finance hidden when I share a Claude chat publicly?**

I had Claude go through my spending using my linked accounts in Personal Finance, and it made a nice chart. I figure balances and amounts get stripped out if I share the chat with a public link, right?

They don't get stripped. If Claude used your linked accounts in Personal Finance during the chat, anyone with the public link can see whatever figures from those accounts appear in your messages and in Claude's responses. A chart or artifact that Claude made is visible too, with its figures. Public links (Free, Pro, Max, and Ultra plans) open for anyone who has them, even without a Claude account, so check the chat's numbers before sharing.